Base input and output prices are only part of what a Claude model costs. For Claude Mythos 5, a 5m cache write is $12.50 per million tokens, a 1h cache write is $20 per million tokens, and the Batch API takes 50% off both input and output. A developer who wants batch discounts and prompt caching rates for Claude models generally will find them inside the full price list, which Claude Platform publishes at https://platform.claude.com/docs/en/about-claude/pricing as its Pricing page.